A policy analyst named Oren transfers between two agencies and notices that Claude Desktop looks sparser at the new one. Connected tools have no icons, their small interactive panels don't appear, and some files show no preview. He suspects a broken installation.

The likelier explanation is a setting in Claude for Government called **Block nonessential services**. Release 2026.11.24.1 added it to the **Config** page, off by default. When it is on, Claude Desktop goes without optional features such as connector widgets, connector and website icons, and some file previews, which matches what Oren sees. He asks an administrator to look at the **Config** page, and she confirms that the setting is on. Reinstalling the app isn't the remedy. If the agency wants those optional features back, the administrator turns **Block nonessential services** off.